**Q: Do I have to say the word "differentiate" for the Claude for Teachers differentiation skill to kick in? I usually just describe my class.**

No, describing your class can be enough. The `k12-lesson-differentiation` skill, published in anthropics/k12-teacher-skills, triggers in two ways. Explicit requests to differentiate, tier or scaffold a lesson set it off, and so do implicit signals such as "my students are at different levels".

The skill's description also sets the timing. It says to load the skill before asking the teacher any clarifying question about the lesson, the tiers or student levels. A remark about mixed levels is therefore meant to bring the skill in first, with any questions about your lesson coming afterward.